Hamid plans to reuse a Claude Tag bundle that another team created, adding a deployment credential for his Claude Code self-hosted runners. He assumes that his request hook on the proxy will see every use of that credential.

Before relying on that, he should look at the bundle's **Everywhere** switch. When it is on, the bundle reaches sessions started at claude.ai/code. It also reaches cloud sessions in Anthropic-hosted environments, and there the request hook from his self-hosted Agent Proxy (public beta) doesn't run. His credential would then cover sessions that his hook doesn't apply to.

The check belongs in two moments: when adding a credential to a bundle, and when relying on an existing bundle for self-hosted runners. Hamid is doing both, so he checks the switch first.